The Reviewer in Claude Science (beta) has Claude check its own work. In Cowork, it requires a new task started in the Claude desktop app, version 19.56994.0 or later. Once Claude has used Claude Science in that task, the member selects **Review** in the task's side panel. Auto-review does not run in Cowork, so the check is started by hand. Interactive viewers, which let researchers explore cell types, gene expression, and proteins, do work in Cowork.